**Q: My script calls the test endpoint for a Claude API telemetry destination and gets HTTP 200. That means the collector accepted the span, right?**

Not necessarily. The beta test endpoint, `POST /v1/organizations/telemetry_destinations/{destination_id}/test`, sends a test span to a registered OpenTelemetry destination and responds with status 200 whether or not the destination answered with a 2xx status. A script that checks only the HTTP status would treat a failed test as a pass.

The outcome is in the response's `result`, whose type is `BetaTelemetryDestinationTestResult`. It has either the type `success` or the type `failure`, and a failure carries its reason in `error`. Have the script branch on `result` and print `error` when the test fails.